**What the `fallback` block's position is used for**

A `fallback` block does more than report a handover between models in server-side fallback (Claude API, beta). Its place in `content` is what the API uses to validate the thinking around it. When a request sends thinking from both sides of the block, the block has to be present and in its original spot. Removing it or shifting it gets that request rejected.